**Is there any credential that reads user-profile messages over the API?**

*I was told that flagged messages sent with a user profile are simply unreadable through the Safety Cases API. Is that true for everybody?*

Not on Claude Platform, where the answer depends on the credential. An access token can't read a flagged message that was sent with a user profile, which is probably where that advice came from. Some Enterprise Admin API keys can read such a message, though only in some organizations, so don't assume that your key qualifies. A key that does qualify has to send the user profile's ID in the `anthropic-user-profile-id` header for that message. On Claude Platform on AWS and Claude Models on Google Cloud (Anthropic managed), the advice holds: the beta Safety Cases API can't read these messages there.